For a weekend project, Yusuf gave Claude one tiny tool and marked it with `"cache_control": {"type": "ephemeral"}` in his Claude API request. He has checked the spelling three times, but no tokens are ever reported as stored for that tool.

His syntax is fine. Prompt caching, the Claude API feature that reuses repeated content, has a minimum length. A cache breakpoint, which is the spot where `cache_control` is set, writes nothing when the content up to that point is under the minimum.

What counts is all content leading up to the breakpoint, in the order tools, system prompt, messages. A breakpoint on Yusuf's last tool is measured against the tools alone, and his single short definition does not reach the threshold. One consequence is that changing his system prompt later would give no partial cache read for the tools.